`document_text_limit_exceeded` is returned with HTTP status 400 by the Claude API's Create a Message endpoint (`POST /v1/messages`). It has two causes. The PDFs in the request may hold too much text, or the request's cited documents and web search results could be split into too many sentences. The fix in both cases is to send less text.